**Adaptive thinking or a thinking budget on a self-hosted server**

An operator of a self-hosted Claude Managed Agents server can decide, for each model, whether the server requests adaptive or enabled thinking. In enabled mode, the server sends a thinking budget measured in tokens. The mode goes in the field `thinking`, written as `adaptive` or `enabled`, and the token count goes in `thinking_budget`. Both sit under the model's ID in `models.settings`, in the YAML settings file.